**A code reviewer flagged my tool called `email` and said to rename it. I always treated the `name` field as an internal ID, where shorter is cleaner. Is the reviewer being picky?**

The reviewer has it right. Each tool that you define for the Claude API has a `name`, a `description` and an `input_schema`, and the name should be specific and descriptive. `email` leaves open whether the tool sends, reads or searches mail, whereas `send_email` states the action. The same reasoning makes `get_current_weather` a better name than `weather`: it tells you that the tool fetches something and that the result is the current conditions. `search_database` is another name of this kind. Rename the tool, and keep a detailed description alongside the new name, because Claude relies heavily on descriptions to work out when and how to use a tool.